**Customer traffic in a workspace with Anthropic Human Review off**

A workspace on Claude Platform can have Anthropic Human Review turned off, and Enterprise Frontier Safeguards (EFS) includes a feature that lets an approved customer's traffic use such a workspace. To see whether a given customer's approval covers it, a platform retrieves the user profile and opens `programs.efs.features`. Each entry in that field reports `active` or `inactive` in its own `status`. The entry for this capability is named `human_review_exemption`.